Sam runs a nightly job that copies a role's permissions into a report. He makes one request and stops, and he now wonders whether the report could be cut short without his noticing.

Two fields in the response of the Claude API's List Compliance Role Permissions endpoint settle this. `has_more` is a boolean that says whether more records exist beyond the current result set. `next_page` is the token for retrieving the following page, and it is a string or null.

Sam's job should check `has_more` after each call. When it is true, the job repeats the request with the `next_page` value as the `page` query parameter, and it continues until `has_more` is false. The token must be passed back as an opaque string, without parsing, because its format may change without notice.